`input_examples` is an optional part of a tool definition in the Claude Messages API. It shows Claude what a good input looks like, such as a full job number. Each example must be valid against the tool's `input_schema`, the JSON Schema that lists its parameters; an invalid example makes the API return a 400 error. These examples belong to a project lookup tool with a required `project_id` string and an optional `fields` array:

```json
"input_examples": [
  {"project_id": "MEG-2026-0142", "fields": ["phase", "status"]},
  {"project_id": "MEG-2025-0417", "fields": ["lead", "hours"]},
  {"project_id": "MEG-2024-0233"}
]
```